The Tool Annotations Interest Group is a community Interest Group (IG) of the Model Context Protocol (MCP), first chartered on 2026-04-20. Its mission is to explore the role that tool annotations play in enabling safe, usable agentic systems across the MCP ecosystem. Tool annotations are hints attached to MCP tools, such as `readOnlyHint` and `destructiveHint`. The group gathers use cases, evaluates existing and proposed annotations, and considers the long-term future of the annotation model.